Pre-registration of the quality floor means fixing the eval score that candidates must reach, along with its rationale, before round 1 of a cost-reduction search for a Claude app. The baseline's best repeat is one example of a floor. The baseline mean read after the fact is never the floor. One measured migration registered its floor above the baseline mean, because a single-repeat score at or just under that mean is as likely below baseline as at it and is not admissible evidence of parity.